After moving his fitness studio's booking site to a new server, Lars finds that members can no longer enter live classes. Each attempt fails with the message "Signature is invalid", and he wants a short list of suspects before he reads any code.

That message is error 3712 in the Zoom Meeting SDK for Web, and it means verification of the join signature failed. The Zoom plugin's error reference, in Anthropic's knowledge-work-plugins repository, names four causes:

1. The SDK Secret doesn't match the SDK Key.
2. The signature was generated with the wrong algorithm; it must be HS256.
3. There is clock skew, a time difference between the server and Zoom.
4. The `appKey` field in the signature is missing or incorrect.

Because the server is what changed, Lars looks first at its clock and at the credentials he copied over.